**Worked example: the backflush check on operation actuals in claude-for-manufacturing**

For quoting, the claude-for-manufacturing consolidated dataset has a `routings` tab (one row per part, revision and operation) and an `operation_actuals` tab (one row per production work order and operation). The `quote-build` skill derives machine hours from them before opening a model, and a current-revision routing or trustworthy actuals turn the design step into a cross-check instead of the basis. Trust is in question because many ERPs close an operation by posting its standard rather than the time it took. The figures below are illustrative.

A routing gives `run_time_per_unit` as 6, and its header says minutes, so `run_time_unit` is `min`. The unit comes from the header or a unit column, never from the size of the number, and the 6 is stored unconverted. A closed work order shows `actual_run_hours` of 10.05 for a `qty_completed` of 100. Since the tabs use different units for this part and operation, `time_unit_flag` names both units and computes no conversion.

The first test, run in code, divides 10.05 by 100 to get 0.1005 hours, or 6.03 minutes, per unit. That conversion serves this comparison only; it is shown and never written back. The result is 0.5% from the standard, inside the 1% limit, so `actuals_confidence` becomes `probable_standard` instead of `recorded`. The second test would set the flag independently if two or more work orders for the same part and operation agreed on run hours per unit within about 1%.

The row stays visible, and its required `confidence_reason` gives the work orders, figures and gap. `quote-build` never ranks it above a geometry-derived estimate, because it may be the routing standard under a work order number.